Grab's Merchant AI Assistant, which runs on Claude and advises the merchant partners of the Southeast Asian super-app, has three key results listed in Anthropic's Grab case study. The merchant issue resolution rate rose by 5.7 percentage points. Inbound merchant conversations grew by 8%. Negative merchant sentiment fell by 25%. The first figure is a change in percentage points, while the other two are given as percentages.